SEP-1302 (created 2025-08-05) weighed using one Working Group concept for all Model Context Protocol (MCP) community groups and decided against it, defining both Working Groups and Interest Groups instead. Interest Groups were made explicitly discussion-oriented, and maintainer involvement in them was made optional. This gave the community a place to drive discussions without the formal expectation of deliverables that applies to a well-defined Working Group.